Suppose a subagent or a background shell is still running in Claude Code and you try to change renderers. The change needs a process restart that would abandon the running job, so Claude Code leaves the renderer alone and saves nothing. You can let the job complete, or end it through `/tasks`, and then repeat `/tui fullscreen` or `/tui default`. The refusal appears as `Cannot switch renderers while work is running in the background`.